Claude in Chrome is a browser extension that is available to all paid plan subscribers. It has to be installed before it can be used. Once the extension is in place, a user can describe the products under consideration or open a few product pages in tabs, then ask Claude to build a comparison, which it drafts in a Google Doc when the user is logged into Google Docs.